A logistics team runs an overnight agent that reconciles shipment records across several carrier systems. Some mornings the job is half done, and the last message is a tidy list of remaining carriers or an offer to carry on. Once it quit after a single timeout.

Those three endings are a known pattern for Claude Fable 5.2 on long, multistep tasks. The model sometimes closes its turn before the work is complete, either by listing what is left, by offering to continue, or by halting at an ordinary obstacle such as a timeout.

The team should check its effort level, the setting that controls how much the model thinks and how many tool calls it makes. Claude Fable 5.2 stops early more often at `low` and `medium` effort. For agentic work at those levels, Anthropic recommends adding "Finishing work" text, which asks for persistence, to the system prompt.